**Q: If I pass `--allowedTools "Bash(git rebase:*)"` to the Claude Code GitHub Action, that unlocks rebasing, right?**

A: It doesn't. Granting the underlying git tool is not enough, because the no-rebase restriction in anthropics/claude-code-action is enforced in Claude's system prompt for the action. According to the action's FAQ, even with `--allowedTools "Bash(git rebase:*)"` Claude will still decline a rebase request and explain the limitation rather than run the command.

When a branch needs rebasing, do it outside the action. You can rebase locally yourself or use the Claude Code CLI, then push the result.